**Can we stop everyone except the brand team from creating design systems in Claude Artifacts? Enterprise plan.**

Yes. On Claude Enterprise plans, custom roles control who can create design systems. Open a custom role, go to its Capabilities tab, and turn Design systems on or off under Artifacts. Turn it on in the brand team's role and off in the others. The Design systems capability grants creating and editing design systems. It doesn't let those users share one with the whole organization or set the organization default, which only an Owner or Primary Owner can do. The feature must also be on at the organization level, because no custom role can grant access to something that's off there.